**Q: I assumed TikTok Ads Skills by PaidSync.ai needs a live link to my ad account, and that it could start editing campaigns on its own. Have I got that right?**

Neither part is right, going by the plugin's Claude marketplace listing. A live link is optional: the skills can work from files you export out of TikTok Ads Manager. If you prefer current data, they can instead work live through the PaidSync connector that comes bundled with the plugin. On the second worry, the listing for TikTok Ads Skills by PaidSync.ai says the skills ask for your approval before any change, so by that account an edit waits for your go-ahead.